# Troubleshooting: `AskUserQuestion` previews do not show up (Claude Agent SDK, TypeScript)

`AskUserQuestion` is the tool through which Claude asks the user a clarifying question with several options. The HTML previews demo in anthropics/claude-agent-sdk-demos passes three `query()` options, and they make a useful checklist:

```ts
permissionMode: "plan",
tools: ["AskUserQuestion"],
toolConfig: { askUserQuestion: { previewFormat: "html" } }
```

**Symptom: questions arrive, but no option ever has a preview.** Check `toolConfig`. The `previewFormat: "html"` setting is what adds `opt.preview`, and without it the options hold only `label` and `description`.

**Symptom: Claude takes actions instead of asking.** Enabling previews is separate from getting Claude to call the tool, and the demo relies on the other two options for that. `permissionMode: "plan"` nudges Claude to ask before acting by placing it in a requirements-gathering frame, where clarifying questions come naturally. `tools: ["AskUserQuestion"]` cuts the toolset down to that one tool, which leaves asking as the only move; writing files and running commands are unavailable.

**Symptom: some options have previews and others do not.** The demo expects this. Claude adds a preview where it helps, such as a color palette or a layout choice, and omits it for yes/no questions and plain text picks. The client handles it by rendering either a card with a preview box or a card with only the label and description.